**Keeping Claude on a goal for weeks**

A team may want Claude to know its context, to accept direction from several colleagues, and to pursue a goal over weeks instead of stopping after a single request. In Claude Tag, that result comes from a set of features working in combination: connections, corrections kept in memory and channel instructions, untagged replies, and routines.